Up to 30 extra days are granted in three situations: a scheduled task's run is overdue, it is still in progress, or the latest run of an enabled scheduled task failed or began with one of its folders missing. Tasks in paused projects don't count. The extra time applies when an organization deploys Claude Desktop with its own model provider and has old Cowork chats and tasks deleted after a set period. It protects a chat's artifacts, which otherwise stay if used within that period. Artifacts made in a task are kept anyway.